A contractor reuses her role-inventory script for a new client and gets HTTP status 400 back, although the same request succeeded for her previous client. In the response body, `error.details.error_code` reads `organization_type_not_supported`.

That code, returned by the Claude API's List RBAC Roles endpoint (`GET /v1/organizations/rbac_roles`), means that the endpoint does not support the organization's type. The RBAC Roles API is available to Claude Enterprise organizations only, so the cause lies in the kind of organization being called, not in her `limit` or `page` values.

Her next step is to ask the client whether the organization behind the credentials is a Claude Enterprise organization. She also updates the script so that this code prints a clear message about the Claude Enterprise requirement.